When a library puts a public type into someone else's namespace, the owner may later add a type with the same name and cause a collision. The Anthropic C# SDK avoids this by giving an `Anthropic` prefix to its public types in namespaces it doesn't own, which in practice means `Microsoft.Extensions.AI` (MEAI). One type lacks the requirement: `AIContentCacheExtensions`, which existed before the convention and is exempted. The rule is enforced in anthropics/anthropic-sdk-csharp by `NamingConventionTest`.